Subagent spawning, the launching of helper agents to take on part of a task, happens more readily on Claude Opus 5 than on prior models. It is worthwhile for large, independent, parallelizable work such as a wide multi-file investigation. On small tasks it multiplies cost and time. A harness that supports subagents has two controls. One is a deterministic cap on how many agents can be launched. The other is prompt guidance: no delegating work that takes a handful of tool calls, no subagents for double-checking its own work, and one subagent where one suffices.